**`BedrockBackend.fromEnv()` in Java**

`BedrockBackend.fromEnv()` produces the backend that `AnthropicOkHttpClient.builder().backend(...)` needs to call Claude on Amazon Bedrock with the default AWS credential provider chain. The class is imported from `com.anthropic.bedrock.backends`. Claude Opus 4.6, shown here, is among the models numbered 4.6 or lower that don't support API version `2026-10-21` on Bedrock. The latest Java SDK sends that version by default, so pin the last major version before it.

```java
import com.anthropic.bedrock.backends.BedrockBackend;
import com.anthropic.client.AnthropicClient;
import com.anthropic.client.okhttp.AnthropicOkHttpClient;
import com.anthropic.models.messages.Message;
import com.anthropic.models.messages.MessageCreateParams;

void main() {
    AnthropicClient client = AnthropicOkHttpClient.builder()
        .backend(BedrockBackend.fromEnv())
        .build();

    Message message = client.messages().create(
        MessageCreateParams.builder()
            .model("global.anthropic.claude-opus-4-6-v1")
            .maxTokens(256)
            .addUserMessage("Hello, world")
            .build()
    );

    IO.println(message.content());
}
```